Two engineers disagree about a fix for their board-game rulebook generator. Its non-streaming call to Claude sets `max_tokens` to 28,000, and the Anthropic TypeScript SDK rejects it with an `AnthropicError` before sending, since values above 21,333 imply an estimate of over 10 minutes. One engineer noticed that the error disappears once a time limit is configured. The other points out that rulebooks never come near that length.

Both fixes work, but they aren't equal. Streaming is the recommended route. Lowering `max_tokens` to 21,333 or less also avoids the error, and it suits these short rulebooks.

Setting `timeout` works because any value, on the client or on the request, turns off the check:

```typescript
const client = new Anthropic({ timeout: 20 * 60 * 1000 }); // milliseconds
```

That option should be chosen only when neither streaming nor lowering `max_tokens` is possible.